Near the end of a long setup conversation, a legal operations manager cannot recall which questions he skipped, and he suspects that two of his answers disagree with each other. He wants to see the loose ends before anything is saved.

That check is built into the `cold-start-interview` skill of the litigation-legal plugin, in the GitHub repository anthropics/claude-for-legal. Before writing the practice profile, the configuration file that the plugin reads from, Claude is told to review every captured answer and list any questions that were skipped, answered with placeholders, or produced a contradiction. The skill supplies the wording: "Before I write your practice profile, here's what's still open: [list]. Want to fill any of these now, or leave them as placeholders?" Claude then waits. The manager decides whether to resolve each item now or leave it as a placeholder.